**No need to leave the 4.x generation to get spans**

A support bot answers quick questions with `claude-haiku-4-5-20251001` and escalates hard ones to `claude-opus-4-7`. Its owners can trace both paths without changing models, since each is supported by the Anthropic SDK's OpenTelemetry tracing. Four further 4.x IDs are supported too: `claude-sonnet-4-6`, `claude-opus-4-6`, `claude-opus-4-8` and `claude-opus-4-5-20251101`. The spans, records of each request the SDK sends, can be viewed in the team's observability platform.